Deeper reasoning comes with a sizing concern in the Claude Messages API. Effort governs how often and how deeply Claude thinks under adaptive thinking, which has no token budget of its own. From the `high` level upward, Claude is more likely to consume the entire output allowance of the request. A developer who moves to one of those levels should check that allowance and leave room in it. The parameter that sets it is `max_tokens`.